Under one week for prototypes and under eight weeks for a full private preview: these are the development times reported in Anthropic's customer case study on Grafana Labs. They describe how quickly the company moved on a multi-agent assistant for observability work that runs on Claude and takes requests in natural language. That product is Grafana Assistant.